No separate activation step follows installation of the financial services plugins in Cowork: they turn on automatically, and the Skills they contain are applied when relevant to the work. A user who prefers to pick a Skill deliberately, for example the `/dcf [company]` Skill that builds a DCF (discounted cash flow) valuation model, can invoke it by hand in the middle of a Cowork session. The controls for that are the "+" button and the `/` character.